Claude Code's keyboard shortcuts are not perfectly uniform: they change slightly depending on which terminal or IDE you run it in. If you move from a terminal to an IDE, or a key you memorized does not act as you expected, you can get the precise list for that environment without leaving the session. Press `?`. The neighboring shortcut `/` serves a different purpose, opening the command menu.